**Is the "1 minute" number for Anthropic's Compliance API Activity Feed a rough guideline I can trim to 20 seconds to get fresher data?**

Leave it at a full minute or more. One minute is the documented indexing lag of the Activity Feed, not a soft recommendation. When you poll by time window, `created_at.lt` (the window's upper bound) should sit at least 1 minute in the past, so that every activity inside the window is already queryable.

With a 20-second margin, an activity that is indexed late is missing from that window's results, and nothing signals the gap. Once `created_at.gte` advances past it, no later window can recover it, so the loss is permanent. Security posture activities can take longer than 1 minute to become queryable.